Months after installing several community-built legal skills, a contracts paralegal wonders whether their authors have published newer versions. She wants the improvements, but she also wants to read what changed before any skill she relies on behaves differently.

The auto-updater skill in the Legal Builder Hub plugin for Claude handles this. It checks installed community skills for updates and shows a diff, meaning a view of the differences between the installed version and the new one. Nothing is applied until she gives explicit approval. To start it, she types a request such as "check for updates" or "update my skills", reviews the diff, and then decides whether to approve the update.